**Q: I found a file called RUNBOOK.md under the Zoom plugin's team-chat skill. What is it for?**

That file is the Team Chat 5-Minute Preflight Runbook, located at `skills/team-chat/RUNBOOK.md` inside the partner-built Zoom plugin in the GitHub repository anthropics/knowledge-work-plugins. The Zoom plugin is a Claude plugin for planning, building and debugging Zoom integrations. The runbook is a short checklist that you run before deep debugging, and its purpose is to catch the most common Zoom Team Chat integration failures fast. Its steps cover the integration type, OAuth endpoints, runtime env loading, app routes and the reverse proxy, curl probes, browser problems, the user OAuth callback flow, and a fast decision tree that maps symptoms to likely causes.